Market Position is the third heading in the analysis framework of the `/competitive-analysis` slash command, which belongs to the research-agent demo in Anthropic's GitHub repository anthropics/claude-agent-sdk-demos. Four bullets sit under it: market share estimates, key competitors, competitive advantages, and weaknesses and vulnerabilities. The command file glosses competitive advantages with the word "moats", writing that bullet as "Competitive advantages (moats)".